A `cmek_preserve` record on the Compliance API Activity Feed does not depend on who started the preservation. Access Transparency on Claude Platform writes it when Anthropic keeps content past the standard retention window, and the initiator can be a human reviewer or an automated safety pipeline. In the ordinary course, a person has reviewed the content before it is preserved. The event is written in both cases because what it reports is a change in your content's retention state, regardless of who made that change.